A procurement manager sorts a spreadsheet of agent configurations by price and asks the developer, Lin, why the team is not simply using the cheapest row.

Lin's answer is that model selection on the Claude API means finding the cheapest tier that still clears the quality bar, so price has to be read next to the pass count. The Claude Cookbook notebook "Cost Optimization on the Claude API" (August 9, 2026) gives an example. In its sweep of models and effort levels for an insurance-claims agent, Haiku with prompt caching (reusing tokens on later turns) was cheapest at about $0.02 per task, $189 to $200 per 10,000 tasks. It passed only 7/10 and 4/10 test claims in two trials, short of the 10/10 bar.

That result applies to that task and that saved run of a nondeterministic agent. Lin adds a pass-count column from repeated tests of their own workload.